Priya maintains a desktop assistant that connects to a dozen Model Context Protocol (MCP) servers. The newer ones say how long their tool list stays good. The older ones say nothing, and her cache code crashes on the absent value.

The hint she is reading is `ttlMs`, a freshness lifetime in milliseconds from SEP-2549, "TTL for List Results", a Final, Standards Track MCP proposal created 2026-04-09. It says that when `ttlMs` is missing from a result, the client SHOULD assume `0`, meaning immediately stale, and rely on its own caching heuristics or on notifications such as `notifications/tools/list_changed`.

This default exists for backward compatibility and matches how clients behaved before the proposal. Priya substitutes `0` for the absent field and keeps her earlier refresh logic for those servers. The SEP is a historical record of the accepted design, so the current MCP specification is authoritative.